**`support_handoff`**

`support_handoff` is an event that Zoom's Virtual Agent samples for Android and iOS forward from JavaScript to native code. The direction matters: the event is passed from the JavaScript side to the native side of the mobile app.

```
support_handoff
```

Forwarding of this event is listed as a confirmed pattern in Samples Validation, a reference in the virtual-agent skill of the Zoom plugin. The Zoom plugin is a partner-built Claude plugin in anthropics/knowledge-work-plugins for planning, building and debugging Zoom integrations.